"Your server" and "the hosted service" are the two forms of the Claude Managed Agents service. The hosted service is run by Anthropic. Your server, in self-hosted Managed Agents, is run by you and has its own database. The API is the same on both, which means the SDK and the `ant` CLI can talk to your server and the rest of the Managed Agents documentation applies to it. The match has exceptions: certain features are available only on the hosted service.